One item that draws on three dimensions is what Claude is asked to write at the end of a science lesson. Students take the Disciplinary Core Idea (DCI) taught that day and put it to use through a Science and Engineering Practice (SEP) and the Crosscutting Concept (CCC) named for the lesson. This single-item task is the exit ticket as defined in the science guidance of `k12-lesson-plan-creation`, one of the skills in Anthropic's GitHub repository anthropics/k12-teacher-skills.